Priya runs platform engineering at a logistics firm that negotiated its own token rates. Every month her developers quote the dollar amounts they saw in their terminals, and every month those amounts disagree with the invoice. She has started keeping a spreadsheet to convert one into the other.

The gap exists because Claude Code, by default, calculates all the cost figures it shows developers at list price. That covers the `/usage` command, the status line, and OpenTelemetry metrics. To line them up with the bill, Priya sets the `modelPricing` managed setting to her organization's contracted rates. Her developers need Claude Code v2.1.242 or later for it to work.

The setting affects reporting only. Anthropic's charges stay exactly as the contract says, and `modelPricing` alters nothing but the numbers Claude Code displays and exports.